Claude Tag's **How should Claude work in channels with guests** setting, which controls Claude in Slack channels that include a guest, splits its choices by role. An Owner or a Claude Tag admin can choose **Restrict** or **Channel only**. Only an organization Owner can choose **Full access** or set a scope, such as a workspace or channel, back to **Inherit**.